`Networking`, a property of `BetaCloudConfigParams` in the Anthropic C# SDK, controls the network setup of a Claude Managed Agents (beta) environment. Assigning it a `BetaLimitedNetworkParams` object produces limited networking. The settings `AllowedHosts`, `AllowPackageManagers` and `AllowMcpServers` should be filled in only when the job needs them, and the example leaves all three unset.

```csharp
using Anthropic.Models.Beta.Environments;

var environment = await client.Beta.Environments.Create(new()
{
    Name = "my-dev-env",
    Config = new BetaCloudConfigParams { Networking = new BetaLimitedNetworkParams() },
});
```